**Three signs on a tunnel's page in claude.ai to check before adding a host or cluster**

Open the MCP tunnel's page in claude.ai and look for three things: a **Beta** badge, the label **Beta token**, and whether a **Connect tokens** section exists. A badge, that label, or an absent section marks the tunnel as a research preview tunnel. Tunnels of that kind have separate upgrade guidance, and it should be read before you set up additional installs of the tunnel stack in Claude Enterprise.